# Troubleshooting oversized images and documents in the Claude Messages API

The Claude Messages API defines error details objects, each identified by an `error_code` string. Two of them concern limits on images and document text.

## `"image_dimensions_too_large"`

This code belongs to `ImageDimensionsTooLargeErrorDetails`, which has two further fields.

**What limit was exceeded?** Read `max_side_length_pixels`. The number is the largest width or height, in pixels, that an image on this request may have.

**Which images are over the limit?** Read `paths`, an array of strings. It gives the position of every image that exceeded the limit, in the order the images were sent, and nested blocks are included. Two forms of path illustrate the notation:

- `messages.0.content.1` points to an image block within a message's content.
- `messages.0.content.1.content.0` points to an image in a `tool_result` block, one level deeper.

An application that handles this error can walk through `paths`, locate each image in the request it sent, and compare both the width and the height of that image with `max_side_length_pixels`. Because the array names every offending image, a request with several oversized images has all of them listed.

## `"document_text_limit_exceeded"`

This code is carried by `DocumentTextLimitExceededErrorDetails`:

```json
{
  "error_code": "document_text_limit_exceeded"
}
```

## Summary

| Object | `error_code` | Other listed fields |
|---|---|---|
| `ImageDimensionsTooLargeErrorDetails` | `"image_dimensions_too_large"` | `max_side_length_pixels`, `paths` |
| `DocumentTextLimitExceededErrorDetails` | `"document_text_limit_exceeded"` | none listed |